A designed binder whose scores fall among the negative controls has failed. Three kinds of negative make that comparison possible: scrambles of several designs that keep their composition, an unrelated but well-folded protein of similar size, and a decoy target, which is an unrelated protein sharing the target's fold class. On the positive side stand a natural partner or known binder taken from a deposited complex, where one exists, and a public engineered high-affinity variant. Running all of them through the same protocol as the designs is check A3 of Anthropic's binder-gauntlet skill.